**Moving some Claude Fable 5.2 threads to a 5.6 model. Opus or Sonnet, if I care about keeping the thinking?**

Pick Claude Opus 5.6. Of the two, only it reads `thinking` blocks from Claude Fable 5.2 and Claude Mythos 5.2, and it reads Claude Sonnet 5.6's blocks as well. Claude Sonnet 5.6 would go without the Fable 5.2 reasoning.

For other threads the choice doesn't matter on this point: Claude Opus 5.6 and Claude Sonnet 5.6 both read thinking from Claude Opus 5.5, Claude Sonnet 5.5, Claude Haiku 5.5, Claude Opus 5 and earlier Opus, Sonnet and Haiku models. These rules for the 5.6 models have not yet been observed directly.